Outside counsel is labeled "required — do not skip" in the international-expansion skill of Anthropic's employment-legal plugin. Its role has three parts: researching and advising on the local employment framework for the role and headcount, reviewing or drafting the local employment agreement, and flagging any structural issues with the proposed arrangement. The briefing request that the skill produces in Step 4 serves as the agenda for this engagement. The skill says to send it at the start and not to ask piecemeal.